**Checking a tool input before decoding it**

Decoding the `input` string of every `tool_use` block is unsafe in Compliance API local session transcripts (Claude Enterprise). An input that overruns `tool_use_input_max_bytes` is cut between characters and has an explanatory suffix added inside the string, which leaves invalid JSON. Tool results over `tool_result_max_bytes` are cut and suffixed the same way. Either skip the shortened inputs or raise the cap and request the page again. The flag to test first is the block's `truncated` field, which is `true` on anything a cap has cut.